A traveler can spend twenty minutes comparing flights, connections and seats, then open a chatbot and be asked, "How can I help?" Justin Wexler, President of Netomi, uses this example to show the limit of turn-based AI, which he calls task-oriented because it waits for a question and overlooks what the customer has already shown. A digital experience, in his view, is a scene that keeps changing and calls for AI that is scene-aware. Netomi's version, which tracks and adapts the experience in real time, is its stream-based agentic system.